**Q: Why does the litigation-legal `/chronology` skill lean so hard toward flagging privilege? My draft is full of verify notes.**

The lean is deliberate. Under the B-mixed privilege posture, for mixed or unscreened documents, Anthropic's `/chronology` skill adds `[SME VERIFY: privilege status]` inline to any entry marked `priv: flag` (confidently or likely privileged, or uncertain) or `priv: review` (no call possible), so counsel sees it during review.

The skill explains this by comparing the two possible mistakes. Under-flagging waives privilege, which it calls a one-way door. Over-flagging gets corrected by counsel in review, which it calls a two-way door. Between those, its instruction is to "Prefer the recoverable error."